**Why some things Claude learned in #data-eng show up in #analytics**

Ask Claude a question in #analytics and it may apply an organization-wide convention that it saved while working in #data-eng, yet a note it kept for #data-eng alone, such as who owns what there, isn't among the notes it reads. The difference comes from the kind of note. The convention was saved for the whole Slack workspace, which is possible from any public channel, and such entries are read everywhere in the workspace, private channels included. The ownership detail was kept for one channel and is read only there. Claude Tag calls these workspace notes and channel notes.